# Four mistaken beliefs about Claude token counting, corrected

Token counting on Claude Platform returns an estimate of a message's input tokens before the message goes to Claude. Each belief below sounds plausible and is wrong.

**"The Google-managed and Anthropic-managed offerings on Google Cloud support different models."** For this feature they match. Claude Models on Google Cloud (Anthropic managed) and Claude Models on Google Cloud (Google managed) both list Messages API token counting as Available for all models, so the choice between them does not change what can be counted.

**"Anything built on Claude Platform can count tokens."** The answer depends on the API. The Messages API has the feature. Managed Agents does not: its status is Not available, so an application built on Managed Agents cannot count tokens there.

**"Zero data retention covers token counting unconditionally."** The status is Eligible, but it carries a qualifier, which is that restrictions apply to Covered Models. Reading only the word "Eligible" drops that condition.

**"Token counting is outside HIPAA readiness."** The `/v1/messages/count_tokens` endpoint is marked Eligible for HIPAA, so a workload that needs HIPAA readiness can use it. The Covered Models qualifier is attached to the zero data retention status, while the HIPAA status is a plain Eligible.

A related slip is to treat the result as exact. The number is an estimate, and the input tokens used when the message is actually created might differ by a small amount.